**Handover memo: our two services and their cache warmers**

Both services below pre-warm the Claude API prompt cache at boot. The warm-up is a `max_tokens: 0` request, which writes the shared prefix at the `cache_control` breakpoint so that the first user avoids the cache-miss latency. The warmers look different from each other on purpose.

**Service A: adaptive thinking on `claude-opus-5-6`.** Real requests send `thinking={"type": "adaptive"}` and `output_config={"effort": "high"}`, and the warmer sends the same two values. Anyone who changes effort or thinking in production must change the warmer in the same commit, or it may go on writing an entry that users never read.

**Service B: extended thinking on a Claude 4.6 model.** Real requests set `thinking.type: "enabled"`. Only Claude 4.6 and earlier models and Claude Mythos Preview accept that setting. Please do not add it to the warmer for the sake of consistency: paired with `max_tokens: 0` it returns `invalid_request_error`. This warmer therefore cannot be an exact match for its traffic and goes out without the setting.

**What is uncertain about Service B.** An unmatched warm-up may or may not help. The outcome turns on where the model renders the thinking configuration in the prompt, and that position is not documented for individual models. We treat it as something to measure. After a deploy, look at `cache_read_input_tokens` on the first real request, which shows whether the warmed entry was read. Each warm-up incurs the normal cache-write charge, so if the entry goes unread, Service B's warmer is paying for a write that shortens no user's wait. Because the behavior is unstated per model, repeat the measurement if Service B moves to another model that accepts extended thinking.